A math homework helper built on Claude has eval cases in algebra, geometry and statistics. Its developer stored only the first few words of each question and sorted each case's labels alphabetically, so "easy" often comes ahead of the subject. In the hill-climbing workflow of the Claude API skill (`/claude-api hillclimb`), which improves an app against a fixed eval round by round, both habits work against the report. Each row of `results.jsonl`, one per case per repeated run, puts the full prompt text in `prompt`, because the report shows it. The `tags` list is ordered, and `tags[0]` is the primary grouping key. To group by subject, the subject goes first and difficulty follows:

```json
{ "prompt_id": "case_17", "rep": 0,
  "prompt": "A ladder leans against a wall at 60 degrees. How high does a 4 m ladder reach?",
  "tags": ["geometry", "hard"] }
```